**Allowed workspace folders and Claude's file tools**

**Allowed workspace folders** is a Config page setting in Claude for Government that lists folders, and it names one of four places where Claude's file tools can write in Chat and Cowork on Claude Desktop. The other three are the attached folders, the session's working folder, and memory. The file tools do not write anywhere outside those locations.